**Q: Does every teammate have to upload our brand files before using Claude Design? Also, we have two separate brands, so I'm worried this gets messy.**

No individual uploads are needed. The brand lives in a design system, which captures your typography, color palette, and component patterns. In a Team or Enterprise organization, once an Owner or Primary Owner sets a design system as the default, it's preselected when people start a new design in Claude Design. Team members just start creating.

Two brands are fine as well. An organization can have multiple design systems, for example for different brands or for different sub-teams, so you can create one for each of your brands.